**Troubleshooting unexpected results from Claude's code execution and file creation**

Code execution and file creation is the Claude feature that writes and runs code in a private computing environment to build documents, spreadsheets and slides. The entries below cover three situations that can look like faults.

**Claude does not produce an Excel, Word, PowerPoint or PDF file in a finance chat.**
Check whether Claude has used your linked accounts in Personal Finance in that chat. Once it has, Claude may be unable to run code, make those four file types, or publish an artifact there. Plain text output still works: Claude can make files such as .csv, .md and .html, and it can show text and tables in the chat. If you wanted a spreadsheet, ask for a .csv file or an in-chat table instead.

**Tapping "Download" on a phone opens something outside Claude.**
On Claude for iOS and Claude for Android this is the expected behavior. The downloaded file opens either in the system preview or in a separate app, such as the Word app for a .docx file.

**An artifact looks different than it used to.**
Artifacts are creations such as HTML or React apps, markdown documents, mermaid diagrams and SVGs. With file creation on, Claude builds them using its computing environment, and for that reason the experience may look slightly different from what you are accustomed to. If an artifact has a real problem, or you have feedback about the change, report it with the thumbs up/down functionality while chatting with Claude.